Maximizing interoperability and keeping SDK complexity low were the two aims behind restricting machine-to-machine authorization in the Model Context Protocol (MCP) to a short list of choices. Under the design proposed on 2025-07-23, a client using the OAuth client credentials flow had exactly two ways to authenticate: RFC 7523 JWT Assertions or a client secret over HTTP Basic authentication. This deliberate limit came from SEP-1046, which has Final status; protocol changes made after its finalization are found in the current MCP specification and changelog.